The `javascript:` URL scheme needs explicit handling in any driver written for the browser toolset, a beta feature of Anthropic's Python and TypeScript SDKs. The driver is the code you supply to operate the browser. When Claude calls the `navigate` member (the action that opens a URL) with such an address, the browser runs the script inside the page that is currently loaded. This happens whether `javascript_exec`, the dedicated script member, is enabled or disabled. Your driver must refuse these URLs.